To get a **Tunnels** entry in claude.ai's **Organization settings**, copy the organization ID from **Organization settings > Organization and access** and send it with a request to the Anthropic account team. No other path to access exists. Once the request is granted, members with the Owner or Primary Owner role see the entry. This is how a Claude Enterprise organization obtains MCP tunnels for its private Model Context Protocol servers.